# Memo to a finance reviewer: what goes into a Managed Agents session's cost

You asked how the spend figure on a Claude Managed Agents session (beta, header `managed-agents-2026-04-01`) is built. The figure is `list_cost`: model tokens, web searches and session running time, priced at public list rates. Negotiated discounts are not part of it.

**Where we take it from.** The platform emits a `session.usage` event immediately before a session goes idle, whatever the stop reason, `budget_reached` included. Each one is cumulative, and it can be read from the events list or the session stream. It holds token totals, `list_cost`, `active_seconds`, request counts under `server_tool_use` (`serverToolUse` in Java and PHP, `ServerToolUse` in C# and Go) and the `budget` when one exists.

**Running time.** The charge of $0.08 USD per hour is computed on `usage.active_seconds`. When three threads work during the same minute, the session-level figure counts that minute once.

**Searches and fetches.** `web_search_requests` is priced per request, at $10 USD per 1,000 searches, so 30 searches add 30 cents. `web_fetch_requests` shows `0` even for an agent that fetched pages, because fetch requests are not metered and carry no per-request charge. Java and PHP spell these `webSearchRequests` and `webFetchRequests`; C# and Go use `WebSearchRequests` and `WebFetchRequests`.

**Why the thread rows don't add up.** Retrieving a thread returns that thread's own `usage.list_cost`. Each of those values is rounded separately and leaves out the session's running-time cost, so their sum will not match the session total exactly. Use the session-level `list_cost` when comparing with the cap, because the budget is enforced against that number.